**Moderating a global feed of mixed text and images**

Suppose a community app has customers around the world who post captions in different languages alongside photos. Its moderation has to handle those languages, ideally without a separate model for each or an extensive translation process, and it has to assess words and pictures together. The multilingual and multimodal capabilities of Claude meet both requirements, since it classifies content in various languages and analyzes text as well as images.